encoder.py, a 304-line file from the Python library toml 0.10.2, was the stress-test file in the first dogfood run of Anthropic's code-migration-kit-with-claude-code. That run migrated toml to TypeScript, and its artifacts are preserved in the repository under examples/run1-toml. The note that records the choice, selection.md, is headed "Stress-test file selection (criteria, not taste)" and lists a score rationale for encoder.py along with the files that were rejected.